Hoping to stop paying for old reasoning in the middle of a tool loop, a developer might try pointing a Claude API agent at another model, such as Claude Haiku 4.5 in place of Claude Opus 4.7. The charge remains. All Claude models keep the thinking blocks from earlier requests of the current assistant turn in the context, and that thinking is billed as input on the requests that follow within the turn.